**Pushing tamper-resistant Claude Code policy to developer machines**

IT teams that already run Intune, Jamf, SCCM, Puppet or a similar device management tool can use it to place Claude Code policy on every developer machine. What they distribute is the file `managed-settings.json`, an approach called endpoint-managed settings. Locking it with OS-level permissions keeps end users from editing it, and on enrolled devices this gives stronger guarantees than server-managed delivery because the OS prevents tampering. One caveat applies on Claude Enterprise: a non-empty server-managed configuration from the admin console wins and does not merge with the file. The `/status` command reports the active managed source.